**Turning on all built-in tools in Claude Managed Agents**

*Do I really have to list bash, read, write and the rest one by one to get them? That seems tedious.*

You don't. A single entry in the agent's `tools` array, supplied when you create the agent, enables the whole built-in toolset of Claude Managed Agents (beta):

```json
{ "type": "agent_toolset_20260401" }
```

Once the toolset is included, each of its tools is on by default: `bash`, `read`, `write`, `edit`, `glob`, `grep`, `web_fetch` and `web_search`. Individual tool names only come into play when you want to disable a tool or override its settings. On Amazon Bedrock the two web tools are unavailable.